# Collecting Data and Generating Schemas in the Apify Plugin

Five skills and one agent make up the Apify plugin for Claude. The skills are named `apify-actor-development`, `apify-actorization`, `apify-generate-output-schema`, `apify-sdk-integration` and `apify-ultimate-scraper`, and the agent is called `apify`. Two of the skills deal with data from different sides: one gathers it from online platforms, and the other produces schemas for the output of an Actor, which is Apify's term for a serverless cloud program.

Gathering is the work of `apify-ultimate-scraper`, which the plugin's Claude marketplace listing presents as a universal AI-powered web scraper for any platform. The sources it names fall into rough groups. Social and video platforms include Instagram, Facebook, TikTok, YouTube, LinkedIn, X/Twitter and Reddit. Three Google services appear: Google Maps, Google Search and Google Trends. Airbnb and Yelp are named as well. The phrase "any platform" is the listing's claim about the skill.

Schema generation belongs to `apify-generate-output-schema`. Its input is an Actor's source code, which it analyzes in order to generate that Actor's output schemas. The listing names three files:

- `dataset_schema.json`
- `output_schema.json`
- `key_value_store_schema.json`

This skill is meant for two occasions, creating an Actor's output schemas and updating them. A person who wants posts from Reddit or listings from Yelp therefore turns to the scraper skill, while a person writing or revising the output schemas of an Actor turns to the schema skill.